Someone building a tutoring app for programming students has a Claude Managed Agents session running and wants to put a test question to the agent. So far she has planned to write a throwaway script just to deliver one sentence.

The `ant` CLI does it in a single command. `ant beta:sessions:events send` delivers an event to a session, and a user's message is an event of type `user.message`. The session's `id`, copied from the output of `ant beta:sessions create`, goes into `--session-id`. The `--event` flag holds the message, whose `content` is a list containing a block of type `text`:

```bash
ant beta:sessions:events send \
  --session-id session_01JZCh78XvmxJjiXVy3oSi7K \
  --event '{type: user.message, content: [{type: text, text: "Summarize the benefits of type safety in one sentence."}]}'
```

Changing the quoted `text` value lets her try other student questions.